To identify exactly which OIDC token was used in a federated authentication attempt, and what its verified claims were, read the token details on the Claude Compliance API's `platform_federated_authentication` activity. The unique identifier, copied from the token's `jti` claim, is in a field also called `jti`. The verified claims come as a map called `claims`. Both are optional members of the `oidc_token` object, which is itself an optional part of `event_data`.